A draft is written, saved to Google Docs, and followed by a Slack notification asking team members to review it. Claude carries out each of those steps in automated workflows built by the product marketing team at Zapier. As Anthropic's case study on Zapier describes it, the same team relies on Claude for material customers see, including keynote presentations, social media and blog posts.